"I can't reach…" is a reply that Claude Tag, Claude working in a team's Slack channels on Team and Enterprise plans, can give when asked to use a tool. In a thread that was started before the tool was connected, this reply means Claude wasn't told about the new connector, the saved connection that lets Claude use the tool. The fix is to start a fresh thread and make the request there.